`rfq-to-quote` is a skill in the Claude for Manufacturing plugin that builds an internal model of the customer's part from the drawing and drafts a geometry estimate from that model. Gate 3 of Chain 1 is the estimator confirming it before any hour is derived. A line that has no model, such as a repeat part, still passes through Gate 3, but on its operation list and tolerance reading instead.